**`mocks/<server>/<tool>.md` in Claude Code plugin evals**

A `<tool>.md` file placed under `mocks/<server>/` answers a single mocked MCP tool during `claude plugin eval` runs (Claude Code v2.1.269 or later). The file's body is the tool result. Two substitutions work inside it: `{{input.<field>}}` for a field of the call's input and `{{file:fixtures/<name>}}` for a fixture file. A case can also have its own `mocks/` directory with an identical layout, and its files override the suite's mocks one file at a time.

For example, `mocks/tracker/get_issue.md`:

```markdown
Issue {{input.id}}
{{file:fixtures/issue.txt}}
```